**MCP tool name uniqueness and the `serverInfo` name**

A tool `name` in the Model Context Protocol (MCP) SHOULD be unique within a server, and that is as far as uniqueness reaches in specification 2026-07-28. Clients or proxies that aggregate tools from multiple servers MAY encounter collisions, for example two servers that each expose a `search` tool. They SHOULD implement a disambiguation strategy, such as prefixing tool names with a server identifier. The server `name` from `serverInfo` SHOULD NOT be relied upon for this, because it is not guaranteed to be unique across servers.